Tomás wrote a set of instructions for formatting invoices and labeled it "Helps with finance stuff." His agent, built with the Claude Agent SDK, loads it without errors and allows it, yet requests like "format this invoice for the client" get a generic answer.

Instructions like these are an Agent Skill, stored as `.claude/skills/<name>/SKILL.md`. Claude invokes a skill when a request matches its description, so a vague description gives it little to match. When a skill goes unused, check that the description is specific and contains relevant keywords. Tomás rewrites the frontmatter with words that real requests use:

```markdown
---
name: invoice-format
description: Format client invoices with line items, tax totals, and payment terms
---
```

If he passes a `skills` list to `query()`, the name `invoice-format` must appear there as well.